What outcome is intended, and how is it measured? Which assumptions remain implicit? What workflows or edge cases are easy to forget? How will anyone know before rollout that output matches intent? The recommended answers are to write explicit specifications and define the maximum possible product (MPP), have Claude point out gaps and unstated assumptions in the plan, enlist Claude in finding overlooked cases, and save and reuse a chronicle of planning artifacts as a record of work. Anthropic published these on May 27, 2026, as best practices from the CodeRabbit team.